`sts:GetWebIdentityToken` is the only action in the IAM policy that Claude Workload Identity Federation (WIF) needs on the AWS STS path, and the policy allows it with `Resource` set to `*`. The policy is attached to the IAM role that the Lambda function, EC2 instance, or ECS task runs as, so that the workload can request identity tokens for the Claude API.

```json
{
  "Version": "2012-10-17",
  "Statement": [
    {
      "Effect": "Allow",
      "Action": ["sts:GetWebIdentityToken"],
      "Resource": "*"
    }
  ]
}
```